"Primary Research & Data. Actionable Intelligence." is the tagline on a Claude Marketplace listing aimed at investors who want a research provider's proprietary work available through their AI tools. The plugin that carries this tagline is BWG Global Research. Its page sits among the marketplace's plugins on claude.com, and a user can add the plugin to Claude from there.